A clinical researcher who runs pediatric asthma studies has never typed a question into an AI tool. His free time comes in gaps of a few minutes between clinic visits, and he assumes any training will expect programming skills or long video sessions.

AI Fluency for Scientists (beta), a course on Claude Academy, was written for someone like him. Its audience is working scientists in the life sciences, whether their work is at the bench, computational or clinical, and it requires no AI experience. Each lesson takes 2 to 7 minutes, short enough to fit a break. Most of the lessons are hands-on exercises done in Claude, so he learns by trying things in a chat. The full course runs to 40 lessons and about 3 hours.